After a Claude chat is deleted through the Claude API, the reply tells the caller that the deletion happened and which chat it applied to. Confirmation arrives as the constant string `claude_chat_deleted`, the default of the optional `type` field. The deleted chat's ID arrives as a string in `claude_chat_id`. Both fields belong to the response of the Delete chat compliance endpoint, `DELETE /v1/compliance/apps/chats/{claude_chat_id}`.